Sharing a working `.claude` directory with a team using Claude Code takes copying rather than rewriting. Each skill goes to `skills/<skill-name>/SKILL.md`, each subagent to `agents/<agent-name>.md`, the hooks to `hooks/hooks.json`, and the MCP server config to `.mcp.json`, all inside one new folder. A manifest can be added at `.claude-plugin/plugin.json`, but it is not required, since Claude Code finds components from the directory structure. The resulting folder is a Claude Code plugin.